**Q: Tracing where a Grid-wide channel's inherited setting comes from, I hit a dead end in the Claude Tag API. Where do I look next?**

Look in claude.ai. A channel stored under a Slack Enterprise Grid's ID inherits whatever settings an owner stored on the Grid itself. The label is what misleads people: the setting's source, which says where a value came from, calls those Grid settings a `slack_workspace`. Pass that source's ID to Get Slack Workspace, however, and the Claude Tag API (beta, Claude Enterprise organizations only) answers `404`. The Grid isn't a resource in this API, so the place to review what the owner stored on it is claude.ai.